**My worker log says `the work item carried no sessions token`. I expected the session to carry on without its memory. Why did it stop? (Claude Managed Agents, self-hosted sandbox.)**

With memory support enabled, `EnvironmentWorker` doesn't fall back to a memory-less run. Downloading a session's memory stores is authenticated with the per-session `secret` on the work item, and when a session has stores attached but that `secret` is absent, the worker fails the work item. Go reports this as `ErrSessionMemoryNoToken`.

There are two known causes: your spawn script didn't forward the secret, or memory on self-hosted sandboxes isn't enabled for your organization. Forward `ANTHROPIC_WORK_SECRET` into the sandbox; `ant beta:worker poll --on-work` doesn't set it for the spawn script, so read it from the work-item JSON on stdin. If a worker that polls and runs in one process still logs this, contact support.